Choosing which reminder to send is tangled in a shipping-manifest auditor: some turns get two reminders and others get a stale one. Its developer wants one function that makes the decision.

Anthropic's orchestration mode example (Claude API, Python, `claude-opus-5-6`) has such a function. It returns the mid-conversation system messages owed this turn, a feature limited to supported models and platforms.

```python
def _due_system_messages(self) -> list[dict]:
    due = []
    if self._exit_pending:
        self._exit_pending = False
        self._mode_announced = False
        due.append({"role": "system", "content": MODE_EXIT})
    if self.mode_on:
        if not self._mode_announced:
            self._mode_announced = True
            self._turns_since_reminder = 0
            due.append({"role": "system", "content": MODE_ENTER})
        elif self._turns_since_reminder >= TURNS_BETWEEN_REFRESHERS:
            self._turns_since_reminder = 0
            due.append({"role": "system", "content": MODE_REFRESH})
    return due
```

A pending exit notice, `MODE_EXIT`, is handled first. While the mode is on, the full text `MODE_ENTER` goes out if it is unannounced; failing that, the one-line `MODE_REFRESH` goes out once the interval is reached. All remaining turns produce an empty list and add nothing.